One Android field and three iOS fields make up the platform-specific part of the init config in the Zoom Meeting SDK React Native wrapper, and none of the four is required. On the iOS side, the partner-built Zoom plugin for Claude lists three strings: `replaykitBundleIdentifier`, `appGroupId` and `bundleResPath`. On the Android side it lists a single numeric field, named `logSize`.

```ts
// iOS
replaykitBundleIdentifier?: string
appGroupId?: string
bundleResPath?: string

// Android
logSize?: number
```